**Why one Claude project doesn't use another's memory**

Suppose a user keeps one Claude project for a novel and a second for a garden plan. While chatting in the garden project, Claude leaves the novel project's memory out. It combines the garden project's memory with what it remembers from the user's chats that sit outside any project, as long as that project's "Use account memory" setting stays on. This follows from how project memory works, with a separate memory for each project. Memory's availability on Team and Enterprise plans depends on the owners.